Which first step fits depends on who is signing up for the Claude API. Someone on a Claude Max, Ultra, or Team plan claims the API credits the plan includes each month. An organization evaluating the API for enterprise use contacts Anthropic sales about a trial. Buying credits in the Claude Console, $5 USD at minimum, is the remaining route. These options matter because newly created Claude API accounts don't include free credits.